`SKILL.md` frontmatter handling in Claude Code improved in two ways in version 2.1.186. The skill keys `display-name`, `default-enabled`, `fallback` and `metadata.*` now accept kebab-case, snake_case and camelCase. A `SKILL.md` file whose YAML frontmatter is malformed now has its skill body loaded with empty metadata, where it used to fail silently.